**Amazon RDS for PostgreSQL in the Claude apps gateway AWS example**

Amazon RDS for PostgreSQL serves as the store for Claude apps gateway in the gateway's AWS example deployment. The gateway is the private HTTPS endpoint that developers sign in to so that their Claude Code sessions can reach Claude models, and the store holds its session state. The database instance is placed in private subnets, next to the gateway container, and is not publicly accessible.